Three of four configuration tests pass on a Keycloak realm for a self-hosted Claude Managed Agents deployment, but the call made with the claim name `platform_test` doesn't log an `answer` of `invalid_request`. Correcting that check and rerunning just that one test isn't enough. A single failure requires the whole set of tests to be run again once the fix is in.